**An array of `ToolUseContent`: parallel tool use in MCP sampling**

An array of `ToolUseContent` blocks is how a model makes multiple tool use requests in parallel in Model Context Protocol (MCP) sampling. The major provider APIs support this. Claude's API supports parallel tool use natively, Gemini's supports parallel function calls natively, and OpenAI's supports parallel tool calls, which can be disabled with `parallel_tool_calls: false`. Sampling, which lets servers request LLM completions through clients, is deprecated as of protocol version 2026-07-28. New implementations SHOULD NOT adopt it, and existing ones SHOULD migrate to integrating directly with LLM provider APIs.